# Briefing: Preparing for the In-House Setup of the litigation-legal Plugin

**Who this concerns.** This briefing is for company counsel about to run `/cold-start-interview`, the setup skill of the litigation-legal plugin in anthropics/claude-for-legal. Its In-house path runs when the role is `in-house` and is skipped for `firm-associate` and `solo` users.

**Purpose.** The path captures risk calibration, the dispute landscape and writing style a single time, so that every matter intake reads from the same frame. Offered defaults can be accepted, edited or left blank.

**Documents to gather.** The interview asks for seed documents, meaning examples of the team's own work: prior board memos, reserve memos, litigation hold templates, exemplar demand letters and a sample risk memo. The target is ten to twenty in total. Below ten, the practice profile's footer is flagged LIMITED DATA; skills keep running, but their outputs are thinner because they match on weaker patterns.

**Why uploads help.** The approach is "templates-first": given an exemplar, Claude is told to read it and ask only about gaps. Pillar 1 (Risk calibration) opens by requesting a risk-calibration memo, reserve-policy document or outside-counsel billing-guidelines doc, from which severity bands, materiality thresholds and the authority ladder are extracted. Without one, the pillar goes question by question.

**Company details.** Pillar 0 (Company profile) needs the org or legal entity, industry, public/private/subsidiary status, regulated status, core jurisdictions, headcount, legal team size, the counsel's name and reporting line, and key internal contacts (GC, CFO, HR lead, Comms, CISO, Board lit/audit chair) with when to loop them in. A populated `## Company profile` block in another `-legal` plugin is copied instead.

**Connectors.** The plugin can use iManage, Google Drive, SharePoint, Box, Gmail, scheduled-tasks, Ironclad, Everlaw, Relativity, DISCO, Aurora, CourtListener, Descrybe, Trellis and TopCounsel, but core features need only file access.